One kind of deletion in Slack ends Claude's work in a thread outright. The session closes and is archived, and continuing the task requires a new thread. Work that Claude had pushed or posted remains in place. The archived transcript still holds the removed message and is kept with the channel's Claude data until that data is deleted. In Claude Tag, the trigger is deleting the first message of the thread, and the outcome is the same with or without replies beneath it.